**Q: One line on our customer's RFQ has no material called out. I figure that means Claude for Manufacturing refuses the whole quote until we get an answer?**

No, only that line is held. The `quote-build` skill in the Claude for Manufacturing plugin tells Claude to skip intake-form line items that have no quantity or no material, quote the rest, and list what is blocked and why. The skill gives an example: "A 40-line RFQ with one underspecified item produces 39 prices and one question, not silence."

After loading the intake form, the skill has Claude look for comparables, which are prior jobs that resemble the new one. For each comparable, Claude is told to show both what made it comparable and how the new job differs from it.